**When did Claude Sonnet 3.7 and the older Haiku models go away?**

*Reviving a side project that names `claude-3-haiku-20240307` and `claude-3-7-sonnet-20250219`. Are those usable?*

Neither is available on Anthropic-operated platforms such as the Claude API. Both are Retired, so requests fail, and the Messages API on the Claude API returns a 404 `not_found_error`.

`claude-3-7-sonnet-20250219` was deprecated on October 28, 2025, and retired on February 19, 2026. `claude-3-5-haiku-20241022`, deprecated on December 19, 2025, was retired that same February day. `claude-3-haiku-20240307` was deprecated on February 19, 2026, and retired on April 20, 2026.

Point the project at active models, for example `claude-haiku-5-5` or `claude-sonnet-5-6`, and test it on them. Amazon Bedrock and Claude Models on Google Cloud (Google managed) set their own retirement dates.